Months ago, Chidi added a workaround to his code-migration agent for a quirk of the Claude model he used then. He has since moved to a newer model and asks whether such a patch can outlive its reason.

Anthropic reported such a case in its April 2, 2026 article on agent harness design. In an agent it built for long-horizon tasks, Sonnet 4.5 would wrap up prematurely as it sensed the context limit approaching. Anthropic added resets that cleared the context window to address this "context anxiety." With Opus 4.5 the behavior was gone, and the context resets had become dead weight in the agent harness, the scaffolding around the model.

Chidi can check his own patch against that pattern by testing whether the quirk still appears on his current model and removing the workaround if it doesn't.